The Zoom Video SDK and the Zoom UI Toolkit share one pair of environment variables, according to the Zoom plugin for Claude in anthropics/knowledge-work-plugins. Its environment variables hub, which normalizes `.env` keys across Zoom products, sends developers to the Video SDK app credentials in Zoom Marketplace for the values. Whichever of the two products is in use, the listed names are `ZOOM_VIDEO_SDK_KEY` and `ZOOM_VIDEO_SDK_SECRET`.